**`pluginConfigs` in Claude Code's `settings.json`**

`pluginConfigs` is the key in the user's `settings.json` under which Claude Code saves non-sensitive plugin `userConfig` values. `userConfig` is the block in a plugin's manifest that declares what Claude Code prompts the user for when the plugin is enabled. Sensitive values, meaning those whose field sets `"sensitive": true`, aren't written under `pluginConfigs`. Claude Code puts them in its credential store instead.